**Owning, reading and reviewing are separate matters**

Under Enterprise Frontier Safeguards (EFS), a beta feature on Claude Platform on AWS, the party that owns the storage is not always the party that can read its contents. Keeping the roles apart makes the setup easier to reason about.

*Ownership.* The bucket is always the customer's, since EFS can't be used without one. The encryption key can belong to either side. A workspace with no customer-managed key attached uses an Anthropic-managed key. A customer who does attach a key can never detach it and loses some features as a result.

*Readability.* A workspace has two storage settings, and the customer's bucket is chosen under each. **Sealed Safety Data storage** receives prompts, responses and model reasoning, encrypted in Anthropic's format. Those objects sit in the customer's bucket, yet the customer's team cannot read them. **Safety Case and Transcript storage** receives the Transcripts and Safety Cases that are intended for that team.

*Review.* Saving EFS switches Anthropic Human Review off for the workspace, and it stays off under EFS. After the change takes effect, the small, specialized Anthropic team stops reviewing new prompts and responses, and Safety Cases become the customer's to review. The same save turns on Access Transparency, which records Anthropic personnel access to the data it covers, unless it was already on. It can't be turned off.

*Availability.* Owning the bucket also carries an operational duty. While the bucket is failing, Anthropic cannot write to it, and roughly 1 day after that data was sent, Anthropic deletes anything it has not recovered. A customer who sees the bucket stop working should tell the Anthropic account team as soon as the failure is noticed.